**Q: How fast did Rakuten get agents deployed on Claude Managed Agents, and for which parts of the business?**

A: Each of Rakuten's agents was deployed within a week, according to Anthropic's post of September 28, 2026. The post says that Rakuten runs specialist agents across five areas: engineering, product, sales, marketing and finance. They run on Claude Managed Agents, Anthropic's suite of composable APIs for building and deploying production-grade agents at scale. The one-week figure applies to each specialist agent, and Anthropic gives it as an example of how teams use Managed Agents.